`artifact-style.md` is a shared file in the Claude for Manufacturing plugin, referenced from the root-cause-capa skill's 8D reference as `../../../shared/artifact-style.md`. Following it, the skill tells Claude to "never restyle a controlled document into the house look." An 8D, the eight-discipline report that goes to a customer against a contractual format, is such a document. The skill gives its reason in one line: "Styling it would make it wrong, not nicer."